**How Web Search Works on the Anthropic API**

Anthropic introduced web search on the Anthropic API on May 7, 2025. It is a tool that gives Claude access to current information from across the web, so that developers can build Claude-powered applications and agents that deliver up-to-date insights. The models that supported it at launch were Claude 3.7 Sonnet, the upgraded Claude 3.5 Sonnet, and Claude 3.5 Haiku, and the behavior described here is what Anthropic announced with those models.

A developer turns the capability on by enabling the web search tool when making a request to the Messages API. The developer does not have to manage any web search infrastructure of their own.

Enabling the tool leaves the decision to search with Claude. When a request would benefit from up-to-date information or specialized knowledge, Claude uses its reasoning capabilities to determine whether the web search tool would help it give a more accurate response. If searching would be beneficial, four steps follow in order:

1. Claude generates a targeted search query.
2. It retrieves relevant results.
3. It analyzes those results for key information.
4. It provides a comprehensive answer with citations back to the material it drew on.

The last step matters for trust. According to Anthropic, every web-sourced response includes citations to source materials, which lets users verify the information directly. Anthropic describes this as particularly valuable for sensitive use cases that require accuracy and accountability.